Before letting his team adopt a new tool, Desmond, a head of product at a payments company, wanted to know what subject knowledge came bundled with it, apart from the commands people type.

Anthropic's Product Management plugin ships seven skills, each covering one area of PM work:

- `feature-spec`, which includes PRD structure and acceptance criteria
- `roadmap-management`, which includes the RICE and MoSCoW prioritization frameworks
- `stakeholder-comms`, which includes update templates by audience
- `user-research-synthesis`, which includes thematic analysis and affinity mapping
- `competitive-analysis`, which includes win/loss analysis
- `metrics-tracking`, which includes OKRs and dashboard design
- `product-brainstorming`, which includes brainstorming modes and session structure

Desmond could hold that list against his team's responsibilities: specs, roadmaps, updates, research, competitors, metrics and ideation each have a skill of their own. The plugin is in Anthropic's knowledge-work-plugins repository on GitHub.